Claude Tag's code channels are Slack channels that were started from another channel, called the parent. Settings in the Claude Tag API (beta, for Claude Enterprise organizations only) normally pass through three levels: the channel, its workspace and the organization's Slack defaults. A code channel gains a fourth level, its parent, placed between the code channel and the workspace. That extra level exists only while the parent is a public channel in the same workspace, and it supplies just two settings: the instructions and the environment.